A product manager who has never played Minecraft joins the Agent Battle workshop and learns that her bot needs a better digging tool before going after gems. She has no idea what goes into making one or when the bot should do it.

The recipe is in the `mining` skill of Agent Battle, Anthropic's Claude Managed Agents demo in the anthropics/cwc-workshops GitHub repository. The skill tells the agent to craft an iron_pickaxe from these ingredients:

- 3 iron_ingot
- 2 sticks

The crafting has to happen at a crafting_table that has been placed. Timing matters too: the skill says to craft the iron_pickaxe before mining diamond, because diamond ore broken with a stone_pickaxe or weaker drops nothing. She checks that her agent gathers the iron and sticks, places the table, and crafts first.